**Can I get Claude to build a feature straight from a GitLab issue without opening my editor?**

Yes. Claude Code GitLab CI/CD, an integration currently in beta and maintained by GitLab, can turn an issue into a merge request (MR). Leave a comment on the issue such as:

```text
@claude implement this feature based on the issue description
```

Claude analyzes the issue together with the codebase, writes its changes in a branch, and opens an MR for review. Mention-driven triggers are an optional part of setup: add a project webhook for "Comments (notes)" to your event listener, and have the listener call the pipeline trigger API with variables like `AI_FLOW_INPUT` and `AI_FLOW_CONTEXT` when a comment contains `@claude`.